**Worked Example: Keeping CSV Uploads Alive After Leaving FTP**

In a sample scenario from Anthropic's Code Modernization Playbook, a logistics company replaces FTP file exchange with a REST API using Claude Code. The old Bash script pulled partners' CSV files off the FTP server with `mget`, handed them one at a time to the Perl script `process_shipment.pl` with no error handling, and moved each into a processed folder. The new TypeScript API still accepts that CSV format through a batch endpoint:

```typescript
this.router.post('/api/v2/shipments/batch',
  this.authenticate,
  upload.single('file'),
  async (req: Request, res: Response) => {
    // Support legacy CSV format while providing modern API benefits
    const shipments = req.body.format === 'csv'
      ? await this.parseCSVFile(req.file)
      : JSON.parse(req.file.buffer.toString());

    const results = await Promise.allSettled(
      shipments.map(s => this.createShipment(s, req.partner))
    );

    res.status(207).json({
      total: results.length,
      successful: results.filter(r => r.status === 'fulfilled').length,
      failed: results.filter(r => r.status === 'rejected').length
    });
  }
);
```

Suppose a partner uploads a file of ten shipments with `format` set to `csv`. The request is authenticated first, and the file is then parsed as CSV; any other format value sends it down the JSON path. `Promise.allSettled` collects an outcome for each creation attempt, marked fulfilled or rejected. If two attempts are rejected, the endpoint answers with HTTP 207 and reports a total of 10, with 8 successful and 2 failed.

Backward compatibility through this CSV batch upload is one of three benefits the playbook lists for the scenario. The other two are a reduction in integration errors through structured validation and real-time tracking via WebSocket connections instead of FTP delays.